A developer running code-review agents on self-hosted Claude Managed Agents replaced the key that signs workers' tokens a few days ago. She is now restoring an older backup and doesn't want the retired key back in use.

That signing key is stored in the database, so the restored copy contains the one from backup time. If you have replaced the key since the backup, delete the restored one, and the server creates a new key when it starts.

On Kubernetes, connect to `<database>` as `<role>`, both named in your connection string, and run:

```sql
DELETE FROM store_config WHERE key = 'worker_token_key';
```

On Docker Compose, pipe the statement into `psql` from the old Compose directory:

```bash
echo "DELETE FROM store_config WHERE key = 'worker_token_key';" \
 | docker compose exec -T postgres sh -c 'psql -U "$POSTGRES_USER" -d "$POSTGRES_DB"'
```

Do this after the database swap and before starting the server.